**Briefing: tracking API consumption against a Salesforce org**

This briefing follows the REST API reference of the salesforce-api skill, which ships in the salesforce plugin of Anthropic's claude-tag-plugins repository. It covers where usage is reported and which fixed caps apply to API work.

*The usage header.* `Sforce-Limit-Info` shows the API call budget over a rolling 24 hours, in this form:

```
api-usage=<used>/<max>
```

It should not be confused with `Sforce-Locator`, a similarly named header that has nothing to do with budgets. That one is the continuation token used to page through bulk query results.

*The limits endpoint.* `GET /limits` reports the org's limits, each as a `{Max, Remaining}` pair. The daily entries named in the reference are `DailyApiRequests`, `DailyBulkApiBatches`, `DailyBulkV2QueryJobs`, `DailyAsyncApexExecutions` and `DailyStreamingApiEvents`. It also names `HourlyTimeBasedWorkflow`, the storage entries `DataStorageMB` and `FileStorageMB`, and the email entries `SingleEmail` and `MassEmail`, and it states that there are more.

*Concurrency.* No more than 25 long-running requests may be in progress at once. A request counts as long-running when it lasts 20 seconds or more.

*Bundled calls.* The Composite resource, `POST /composite`, packs several subrequests into one call, up to a maximum of 25. Within those 25, at most 5 may be query or sObject-collections subrequests. Composite Collections, which act on many records in one call through `/composite/sobjects`, take up to 200 records.

The number 25 thus appears twice with separate meanings: once as the subrequest cap for a single Composite call, and once as the cap on concurrent long-running requests.